**A Google Cloud project with an outdated note**

Ibrahim joins a media company that reaches Claude through Google Vertex. An old internal wiki page says that access is invitation-only, and the Python code builds a fresh client for every variation in settings. He also wants to hand the client its login details explicitly.

The wiki is out of date. Version 0.21.0 of the Anthropic Python SDK (2024-03-19) recorded that the Vertex API was no longer in private beta. The Vertex client, which the SDK provides for that platform, then gained a credentials argument in version 0.30.0 (2024-06-26). Version 0.31.0 (2024-07-10) added `copy` and `with_options` to it.

For passing credentials directly, 0.30.0 is enough. To also stop rebuilding clients for each variation, Ibrahim needs at least 0.31.0.